**Adding a private repository that Claude can't reach yet**

Selecting a private GitHub repository in Claude, or pasting its URL, doesn't work until Claude has access to that repository. Access is arranged on GitHub, on the Claude GitHub App installation page, and you choose the repository a second time after it's granted. You reach that page through the **here** link in the message beginning "Claude cannot access that resource," which the GitHub integration shows in its **Add content from GitHub** dialog.